A secret exported as an environment variable is visible to sandboxed Bash commands in Claude Code, and credential files outside the common locations are readable by them. Starting with v2.1.341, Claude Code hides those common credential locations by default, which leaves the rest to you. To limit access, deny every remaining file, folder, and variable one by one in `~/.claude/settings.json` under `sandbox.credentials`.

```json
{"sandbox": {"credentials": {"files": [{"path": "~/.kube", "mode": "deny"}]}}}
```